# Code Review: Editing and Versioning a Claude Custom Skill in Python

This review covers two pieces of Python modeled on the Claude Cookbook custom skills notebook. A custom skill is a directory of files, uploaded through the Skills API, that gives Claude specialized knowledge.

**Piece 1: the version helper**

```python
from anthropic import Anthropic
from anthropic.lib import files_from_dir

def create_skill_version(client: Anthropic, skill_id: str, skill_path: str):
    """Create a new version of an existing skill."""
    try:
        version = client.skills.versions.create(skill_id=skill_id, files=files_from_dir(skill_path))
        return {
            "success": True,
            "version_id": version.id,
            "created_at": version.created_at,
        }
    except Exception as e:
        return {"success": False, "error": str(e)}
```

- The attributes are read correctly. The object that `client.skills.versions.create` returns in the Anthropic Python SDK has `version.id`, the identifier of the new version, and `version.created_at`, its creation time.
- `skill_path` should point at the skill's directory. `files_from_dir` turns that directory path into the `files` argument, and the notebook supplies the directory rather than the single edited file.
- Because the try/except converts exceptions into a dictionary, callers must branch on `result["success"]`. A failed result contains `error` and has no `version_id` key.

**Piece 2: the guarded edit**

```python
insert_pos = content.find(" }\n }")
if insert_pos != -1:
    new_content = content[:insert_pos] + healthcare_benchmarks + content[insert_pos:]
    with open(interpret_file_path, "w") as f:
        f.write(new_content)
else:
    print("The file structure may have changed.")
```

`content` is the text of the skill's script, `interpret_file_path` is its path, and `healthcare_benchmarks` is the string being added. The `!= -1` check should stay. `find` returns `-1` when the marker is missing, and in that case the code warns that the structure may have changed and never opens the script for writing, so the file stays as it was.